**Why webhook mode carries most of the MCP events threat model**

SEP-3415 (MCP Events Extension, created 2026-10-05, Final) defines three delivery modes: poll, push and webhook. Its threat model divides in two. Payload threats, such as prompt injection, and authorization threats, such as treating receipt of an event as authority to act, apply whichever mode is used. Every other listed threat is specific to webhook mode, the only one in which the server makes outbound requests to URLs that a client supplied.

A client-chosen URL can point inward. In SSRF and DNS rebinding, the server is coerced into requesting internal hosts. The defence has three parts: the IP is validated at delivery time against the IANA special-purpose registries, the connection goes to that validated IP while keeping the original Host and SNI, and redirects are not followed. Operators may add an allowlist of callback URLs.

An outbound request can also be captured and sent again. Three measures counter replay. The `webhook-timestamp` header sets a freshness window, with rejection after 5 minutes. The `webhook-id` header allows duplicates to be dropped. The challenge nonce used in endpoint verification works once and is short-lived.

Finally, a webhook subscription can be tampered with by another tenant who guesses the values that identify it, in order to unsubscribe it or rotate its secret. For that reason webhook mode demands an authenticated principal and makes `principal` part of the subscription's identity. The `id` that the server derives only routes requests and confers no capability.

These are the rules as accepted, and later changes appear in the current MCP specification and its changelog.